**Cloverleaf in the Claude Marketplace: An Overview**

Cloverleaf is listed in the Claude marketplace as an integration that brings its personality insights into Claude. The stated purpose is to help users understand how they and their colleagues work together. Cloverleaf describes the resulting coaching as "grounded in real assessment data, not generic advice."

The raw material is a set of personality and strengths assessments that a team has already taken. Four are named as examples: DISC, 16 Types, Enneagram and Motivating Values. Cloverleaf turns those existing results into coaching that a person can use in the moment, inside Claude.

Use begins once a Cloverleaf account is connected. From that point the user can ask Claude about the people they work with. The Cloverleaf listing gives three sample questions: "How do I work best with Dana?", "Help me prep for my 1:1 with my manager," and "How should I give this feedback?" A 1:1 is a one-on-one meeting. The listing describes three steps behind each answer: Claude looks up colleagues in the user's organization, pulls their assessment-based insights, and then responds with guidance that is specific and behavior-based.

Among the key features that Cloverleaf lists for the integration is a claim about the basis of this guidance, namely that it is "grounded in validated assessment data, not stereotypes." That description is Cloverleaf's own characterization of its Claude integration.